**What comes with the CoDesign plugin? A list is fine.**

The CoDesign plugin's page in the Claude marketplace has a "What's included" list. It shows the Codesign component and, alongside it, six skills:

- animate
- api
- brand
- create
- formats
- guide

Three of these skills act on designs: create makes a new one, animate puts an existing one in motion, and brand applies a brand kit. The other three are references: api for TypeScript signatures, formats for canvas formats, and guide for documentation.